**Configuring permissions in Claude Code's settings file**

The settings file is where Claude Code's permission behavior can be configured, including the permission modes (Manual, Accept edits, Plan mode and Auto mode) that control when Claude asks before acting. Caution is needed when skipping permissions. Giving Claude Code free rein to run commands means a mistake could be harder to catch before it happens.